**Router update and the old pair in the merge step**

In the merge step of Anthropic's single-agent-loop-kit, the router (the agent that sits in front of the specialist subagents) is updated to have one entry instead of two, and the rules about calling one agent before the other are deleted. The old pair's code and prompts stay in the repo, out of the router's sight, until the person says keep. The variant that gets scored on the eval offers only the merged agent.